Historical data comes first among the ways to obtain a Claude API cost-per-task baseline, because using it costs nothing. It exists in two forms. One is the usage and cost reports, which supply the dollars but no count of tasks, so the denominator has to come from the developer or from the application's own logs. The other is the set of `usage` objects (token counts per call) that the application has logged itself, which are rolled up per task.